A data engineer is annoyed by approval prompts and has heard there is a way to make Claude Code stop asking almost entirely. She is about to switch it on from her everyday laptop, where all her other projects live.

The mode she heard about is `bypassPermissions`. It skips most permission prompts and most safety checks as well, so it only makes sense in an isolated container or VM. Her laptop is neither. If she wants this mode, she should run Claude Code inside a container or virtual machine first. Any `deny` permission rules she has configured still hold under `bypassPermissions`, as they do in every mode.

On the laptop itself, auto mode suits her goal better. Claude works without stopping for routine approvals while a classifier model checks actions before they run, and it is what interactive terminal and VS Code sessions start in.